An upgrade from the legacy Python-only sandbox on the Claude API has two parts, one for the request and one for the response. On the response side, any application that reads result blocks in code should have its handling reviewed, as new block types for Bash and file operations take the place of the old Python ones. On the request side, the code execution tool's type changes. Where requests named `code_execution_20250522`, they now name `code_execution_20250825`, as in this Python SDK tool list:

```python
tools=[{"type": "code_execution_20250825", "name": "code_execution"}]
```